Gustavo runs promotions for a cosmetics store with a rule of at most three discounted kits per buyer. A teammate proposes adding a sentence about it to the assistant's prompt, and Gustavo doubts that is enough.

The reference architecture in anthropics/commerce-agents divides the enforcement. Eligibility, pricing, inventory and quantity rules are enforced in the backend, the class a deployment implements to connect its systems (`StorefrontBackend` for a shopping agent, `MerchantBackend` for a merchant agent). The gates do a different job: they check provenance and caps. Gustavo's three-kit limit is a quantity rule, so it belongs in the store's `StorefrontBackend` implementation. The commerce-architecture skill of the commerce-builder plugin also warns against enforcing a cap or a permission in prompt text alone, saying it belongs in the executor or the backend.